Someone who wants Claude to check when they're free, say who is attending a meeting, put a new event on the schedule, move or remove an existing one, or reply to an invitation needs the Google Calendar connector, provided the calendar is in Google. One warning comes with the ability to make edits: under certain settings, the **Auto** permission mode among them, Claude may make a calendar change with no request for approval beforehand.